# Worked example: remembering approvals per site

A developer uses the browser toolset (`browser_toolset_20260801`) in the Anthropic Python SDK and wants a person to approve typing once per site, while `javascript_exec` and `file_upload` are asked about every time. The logic lives in `confirm`, the callback asked before each call.

```py
import json
from urllib.parse import urlsplit
from anthropic.tools.browser import BetaConfirmContext

approved: set[str] = set()

def confirm(context: BetaConfirmContext) -> bool:
    always = context.member in {"javascript_exec", "file_upload"}
    if not always and context.member not in {"type", "key", "form_input"}:
        return True
    host = urlsplit(context.tab_url).hostname if context.tab_url else None
    if not always and host and host in approved:
        return True
    page = json.dumps(context.tab_url) if context.tab_url else "an unknown page"
    ok = ask_user(f"Allow {context.member} on {page}?\n{json.dumps(context.input.to_dict(), indent=2)}")
    if ok is True and host and not always:
        approved.add(host)
    return ok
```

`ask_user` is the developer's function for prompting a person.

The memory is skipped whenever the URL is missing or has no host, as with `about:blank` or a browser error page. `context.tab_url` is `None` on the first call and for a tab that the driver's report does not list, and that value means the page is unknown rather than empty. Even a present URL is only the one in the driver's last report, so the page may have moved and the approved call runs wherever the tab is by then.

Both the URL and the input pass through `json.dumps`, which escapes every non-ASCII and control character. The model may be relaying page content, and the approver has to read what will actually run.

The URL in the prompt is unredacted: URLs reach `confirm` and the model with any credentials and `data:` bodies. Like titles, file names and downloaded files, they are untrusted and are never executed, stored as trusted or forwarded unchecked.